**`anthropic-beta: efs-2026-10-01`: automatic on some calls, manual on others**

`anthropic-beta: efs-2026-10-01` is the beta header for Admin API requests that set up customer-owned storage in Enterprise Frontier Safeguards (EFS). The Anthropic SDKs add it themselves on External Storage requests, those that deal with Anthropic's record of your bucket. They leave it off workspace requests that set `inference_data_privacy`, such as attaching or detaching storage, so there you pass `efs-2026-10-01` to the SDK yourself. Your credential and the `anthropic-version` header need no such step, since the SDK supplies them in both cases.